# How to Format a Comps Spreadsheet with the comps-analysis Skill

The comps-analysis skill, part of the market-researcher plugin in Anthropic's financial-services GitHub repository, teaches Claude to build comparable company analyses ("comps") in Excel. It includes a formatting checklist that is optional and meant to be adapted to the user's preferences, so the fonts and colors below are defaults that give way to a user's own style or template.

**1. Set the type.** The default font is Times New Roman, at 11pt for data and 12pt for headers.

**2. Color the structural rows.** Section headers default to dark blue #17365D with white bold text. Column headers default to light blue/gray #D9E2F3 with black bold text. Statistics rows default to light gray #F2F2F2.

**3. Even out the grid.** Apply no borders, since the aim is a clean, minimal appearance. Give the columns a uniform width and the rows a consistent height, typically 20-25pt for data rows. Center-align all metrics, and format numbers with proper decimal precision and thousands separators.

**4. Separate companies from statistics.** Leave one blank row between the company data and the statistics rows. Do not insert a separate "SECTOR STATISTICS" or "VALUATION STATISTICS" header row.

**5. Document the inputs.** A hard-coded input is a value typed into a cell rather than calculated by a formula. Every such cell needs a comment that gives either the exact data source or an explanation of the assumption behind the number. Where applicable, add hyperlinks to cells, pointing to SEC filings, data provider pages or reports.